**Saving by reflex before every request**

Before asking Claude to touch his code, Bartholomew saves every open file by hand. He develops firmware for garden sensors and worries that Claude will work from an older copy on disk while his latest edits sit unsaved in the editor.

The Claude Code VS Code extension already covers this with `claudeCode.autosave`. The setting defaults to `true`, and it auto-saves files before Claude's Read, Edit, and Write tools run. Bartholomew can drop his manual habit as long as the setting stays on.

To confirm the value, he opens VS Code's settings (`Cmd+,` on Mac, `Ctrl+,` on Windows and Linux) and searches for `claudeCode.autosave`. A developer who does not want the extension saving files before those three tools run can turn the setting off in the same place.